Verifying that a rule was handed to each agent in a Claude Managed Agents (beta) workflow run can be a plain text search. A developer obtains the dynamic workflow by asking the agent to print it (a paid turn that produces the agent's copy, not a record) and looks for the rule's own words. The step that comes first is in the system prompt of the agent that writes the workflow: next to the rule, it says "state this to every agent word for word".